The SDK session tool runner is the recommended way to execute custom tool calls in a Claude Managed Agents client that real users depend on, provided no call needs approval. It exists in Python, TypeScript and Go. Three situations call for your own loop instead, built from the reference custom tool loop: tools that involve approvals through the `auto` or `always_ask` permission policy, calls that last longer than the runner's limit (325 seconds, changeable in Go with `ToolTimeout`), and clients written in any other language.